**How does Claude Code's fullscreen mode actually work under the hood? Does it redraw the whole chat every time?**

No. Fullscreen rendering, a research preview in the Claude Code CLI, renders just the messages that are visible at the moment, so less data travels to your terminal with each update. It draws on the terminal's alternate screen buffer, the same approach `vim` and `htop` take. As a result, the conversation lives in that alternate buffer and not in your terminal's regular scrollback. Because only the visible messages are kept in the render tree, memory use stays constant however long the conversation gets.